The `scope` field in the managed configuration entry for the local Microsoft 365 connector lists scopes by name, and Claude Desktop on 3P checks those names when it parses the entry. If the field contains a scope name that the app doesn't recognize, the whole entry is rejected. The connector, which is the Microsoft 365 server built into the app, then doesn't appear in settings. The app's `main.log` has a line naming the dropped entry.